When assigning AWS IAM permissions on Claude Platform on AWS, separate the principals that run self-hosted environment workers from all others. Only the worker principals should be allowed to process environment work items, meaning to poll for them, acknowledge them, heartbeat, stop them, and post results. That permission is `aws-external-anthropic:ProcessEnvironmentWork`, and the managed policy that includes it is named `AnthropicSelfHostedEnvironmentAccess`.